**Handoff letter: you now own the extraction eval**

Dear Tomás,

The eval for our Claude API extraction service is yours from Monday. It runs a fixed set of cases and has a judge model grade each output against a rubric. Here is what I would want to know in your place.

Expect the suite to change under your hands. We run it as a living suite, which means three kinds of edit keep arriving:

- A failure mode that shows up in production for the first time becomes a case.
- An item that has saturated, so that it no longer tells candidates apart, gets hardened.
- The judge gets re-calibrated when it drifts.

You will meet the term "tier-3 auditor" in the eval health checklist. The idea behind it is simple. In its small form, a strong model reads our cases, our rubric and several graded transcripts, and points out labels that a reasonable person would dispute. The tier-3 auditor is that review scaled up.

People will audit your eval, and you will audit theirs. An audit report exists to flag what deserves another look. It is not a grade on the author, who nearly always knows about a constraint, a deadline or a deliberate trade-off that the auditor has never heard of. When a report questions something I built, ask me before changing it, because I may have had a reason. When you write a report for someone else, assume they had reasons too.

Best,
Ines